Having zero data retention for eligible Messages API features does not carry over to every place where Claude can be used. An organization with legacy zero data retention (Legacy ZDR) enabled should treat two surfaces as uncovered. One is excluded for any usage at all: the Claude Console, playground included. The other is not ZDR-eligible at the current time: Claude for Excel.